**Q: No error code, and our key verifies fine, but one Claude feature just isn't working anymore. Did I misconfigure something?**

Possibly not. Customer-managed encryption keys (CMEK) turn off some features, so a feature that stopped working might be one of those. Anthropic keeps two separate lists of these features, one for Claude Platform and one for Claude Enterprise. Check the list for the product you use and see whether the feature is on it.

If the feature isn't listed and none of the documented CMEK causes fits your problem, contact your Anthropic account team.